The deprecation marker that a Tier 1 Model Context Protocol (MCP) SDK adds under SEP-2596 (created 2026-04-17, Final) is a language-native annotation, such as `@Deprecated` in Java or `[Obsolete]` in .NET, placed on the API for a Deprecated feature. It applies to the SDK's API surface and is not conditioned on which specification revision a consumer targets. Consumers who are still on an earlier revision therefore see it as well, and the policy treats that as an intentional forward signal.